Hundreds of customers asked when Claude models would be added, according to Yash Tekriwal, Head of Education at a sales outreach company whose platform lets users select their preferred model. His colleague, Software Engineer Adam Eldefrawy, recalled that users were "begging us to implement Claude." Anthropic's case study credits this demand from the user community with a crucial role in bringing Claude to that platform, Clay.